A warehouse operations manager wants quicker answers in a Slack thread about a stalled shipment. He tried writing "please hurry" at the end of his messages, with no effect.

Claude Tag has a command for this. He sends it in the thread he wants sped up:

```text
@Claude !fast
```

This enables fast mode, which gives faster output at a higher cost per token, and Claude posts a reply in the thread to confirm. There is one prerequisite outside his control: an Owner has to allow fast mode for the organization first. Until that happens the option isn't available, so if his company hasn't enabled it, the Owner is the person to ask.